`CLAUDE_CODE_PLUGIN_CACHE_DIR` overrides the plugins root directory in Claude Code, which defaults to `~/.claude/plugins`. The name is misleading: the variable sets the parent directory, not the cache itself. Marketplaces and the plugin cache live in subdirectories under whatever path you give. In a settings file, write the absolute path, since no shell expands `~` or `$HOME` there.

```json
{
  "env": {
    "CLAUDE_CODE_PLUGIN_CACHE_DIR": "/home/you/claude-plugins"
  }
}
```